In Claude Platform OAuth (beta), the term Claude organization means an organization account with Anthropic, and a billing link has one on each side. Your company owns the first. The customer who links for billing owns the second. Three objects sit in your company's organization: the OAuth app that identifies your product to `auth.claude.com`, the user profiles that each stand for one of your customers, and the operator service account, a non-human account that your back end authenticates as when billing a customer. Endpoints, parameters, and behavior can change during the beta.